One dependency covers both Amazon Bedrock endpoints that the Anthropic Java SDK supports for calling Claude. An application that goes through the `InvokeModel` API on `bedrock-runtime` creates its backend with `BedrockBackend.fromEnv()` or `BedrockBackend.builder()`. An application that targets `bedrock-mantle` calls `BedrockMantleBackend.fromEnv()` or `BedrockMantleBackend.builder()` instead. The chosen backend is given to `.backend()` on `AnthropicOkHttpClient.builder()`. The shared add-on is `com.anthropic:anthropic-java-bedrock`, kept at the same version as the base artifact:

```kotlin
implementation("com.anthropic:anthropic-java:3.27.0")
implementation("com.anthropic:anthropic-java-bedrock:3.27.0")
```